**Is the prompt injection warning for Claude for Excel just boilerplate, or has anyone shown it can happen?**

It has been demonstrated in testing. Prompt injection means hidden instructions in a file that try to trick Claude into unintended actions. Testing has identified scenarios in which Claude for Excel, the Excel add-in, can be manipulated to extract sensitive information, modify critical data or perform destructive actions if it is allowed to act without verification. That condition is where you have influence. Stick to trusted spreadsheets, and when the add-in asks you to confirm a risky operation that Claude has proposed, check what it would do before approving, particularly with files from external sources.